An engineering manager at a travel company is asked how much her six developers can deliver next quarter. Multiplying six people by every working day gave her a figure the team has never met.

The roadmap-update skill in Anthropic's Product Management plugin lays out a fuller way to estimate capacity. She starts with the number of engineers and the time period, as she did. She then subtracts known overhead: meetings, on-call rotations, interviews, holidays and PTO (paid time off). If anyone has recently joined, she factors in ramp time for the new members.

As a check on the result, the skill cites a common rule of thumb: engineers spend 60-70% of their time on planned feature work. Her first calculation had assumed that all of their time was available for it.